**Precise instruction following and tool actions**

Precise instruction following is a trained trait of Claude's latest models, including Claude 4.6 and later and Claude Haiku 4.5, and it means they benefit from explicit direction to use specific tools. Ask for suggestions and Claude will sometimes give only suggestions, even if you wanted edits:

```text
Can you suggest some changes to improve this function?
```

Either of these direct commands gets Claude to make the changes:

```text
Change this function to improve its performance.
```

```text
Make these edits to the authentication flow.
```